**The file name comes from Anthropic's API, so do I really need to sanitize it?**

Yes. Treat the name of a Compliance API file download as untrusted whichever way you obtain it. A script has two options for getting it: read the `filename` field from the chat messages or Get file metadata response, or decode the `filename*` value in the download's `Content-Disposition` header. Before either becomes an output path, apply three rules:

- Drop any directory part so that only the base name remains.
- Permit only characters that are safe on your filesystem.
- Reject a name whose first character is `-` or `.`.

Run these checks on every Claude Enterprise chat file your script saves, including ones whose names look ordinary.